To find out which sandbox violations a particular command caused, a program using the Anthropic Sandbox Runtime calls `getViolationsForCommand(key)` or `annotateStderrWithSandboxFailures(key, stderr)`. Both need the key that was in effect when the events were recorded. Proxy denies, seccomp events and seatbelt log lines seen during the wrapped command's run are filed under this value, known as the attribution key, and unless the caller chooses otherwise it is the wrapped string.